**Which work survives when you stop a session's agent?**

Consider a Claude Managed Agents (beta) session that has a workflow run open and also uses async tools, meaning that the agent calls tools from scripts it has written. After you stop the agent, the workflow run has not been ended. An unfinished script, by contrast, is terminated if the stop reaches its thread, and its calls are closed along with it. This split between runs that remain and scripts that end is how the `user.interrupt` event behaves.